**How prompt caching is billed on Claude Platform**

Prompt caching changes what resent context costs, not whether it is resent. The cached prefix is billed at the cache-read rate in place of the input price, and it processes faster. That rate differs by model and is a tenth of the input price or less. Each turn pays the 1.25x cache-write rate only for new content. With a default cache lifetime of 5 minutes and agent turns arriving seconds apart, the discount reaches most tokens on every turn.